**Q: My MCP events client switches on `EventNotFound` and `SubscriptionNotFound`. A colleague says those are gone. True?**

Yes, those came from an earlier draft, which minted seven event-scoped codes including `EventNotFound`, `TooManySubscriptions` and `SubscriptionNotFound`. SEP-3415, the MCP Events Extension (created 2026-10-05, Final), instead uses five general-purpose codes that carry their specifics in a typed `data` discriminator, alongside the base `InvalidParams`. Static request errors fold into `InvalidParams`.

Your client can still distinguish every case it acts on, by code, by method or by `data`. The change keeps the shared error range uncluttered and lets future SEPs reuse codes.

Whether to allocate new codes at all, or fold them into `InvalidParams`, remained an open question in the proposal, so consult the current MCP specification.